The memory tool's `view` command on a file is answered by the application with the file's text in a `tool_result` block. In an example for the Claude API (Claude 4 and later models), a header names the file, and each following line starts with a padded line number and a tab.

```json
{
  "type": "tool_result",
  "tool_use_id": "toolu_01D5E6F7G8H9I0J1K2L3M4N5",
  "content": "Here's the content of /memories/customer_service_guidelines.xml with line numbers:\n     1\t<guidelines>\n     2\t<addressing_customers>\n     3\t- Always address customers by their first name\n     4\t- Use empathetic language\n..."
}
```